**Registering a key held in Google Cloud KMS**

To use a Google Cloud KMS key as a customer-managed encryption key (CMEK) on Claude Platform, gather its complete resource path, which covers the project ID, region, key ring name, and key name. Send it through the Admin API with the Python method `client.organization.external_keys.create`, placing the path in `key_name`. Claude Models on Google Cloud (Anthropic managed) follows different setup steps.

```python
client = anthropic.Anthropic()

resource = "projects/<project-id>/locations/<region>/keyRings/<keyring-name>/cryptoKeys/<key-name>"
key = client.organization.external_keys.create(
    display_name="<friendly-name>",
    geo="us",
    provider_config={"type": "gcp", "key_name": resource},
)
print(f"id: {key.id}")
```